As the entry point for beta batch work, `client.beta().messages().batches()` handles every Message Batch in the Claude Java SDK that depends on a beta feature. Message Batches process Messages API requests asynchronously. One example of such a feature is `output-300k-2026-03-24`, which raises the `max_tokens` cap to 300,000 but works only on supported models, not Claude Opus 5.6 or Claude Sonnet 5.6.

```java
import com.anthropic.models.beta.messages.batches.BatchCreateParams;

client.beta().messages().batches().create(BatchCreateParams.builder()
    .addBeta("output-300k-2026-03-24")
    .addRequest(request) // targets a supported model
    .build());
```